A board-game rules helper builds its Claude client from a settings file and forwards whatever is filled in. On the Python `anthropic` SDK v2 (API version `2026-10-21`), one developer's setup raises `ValueError`, which the old `except TypeError` handler doesn't catch.

In v2 the client's credential is one of `api_key`, `auth_token`, `credentials`, `config`, or `profile`. Two or more in the constructor, or in one `copy()` or `with_options()` call, raise `ValueError`:

```python
client = Anthropic(api_key=key, auth_token=token)  # raises ValueError
```

`None` doesn't count, so unused settings can be passed as `None`. Version 1 raised `TypeError`, and only for two of `credentials`, `config`, and `profile`, so the handler needs updating too.

Platform clients keep their own rules. `AnthropicAWS`, for example, accepts `auth_token` next to `api_key` without an error and sends the key.